**Decision guide: correcting a practice profile in the law-student plugin**

The law-student plugin in Anthropic's claude-for-legal GitHub repository keeps a practice profile for each student. This is a config file, written by the `cold-start-interview` skill, that records things such as classes, bar jurisdiction and learning style. The note that ends the interview describes how to find a problem in the profile and offers three ways to fix it.

**First, locate the problem.** According to the note, output from a skill that feels off usually points to a position in the profile that needs tuning, and the output itself will say which position that is.

**If you can state the change in a sentence, say it.** The note tells students that this option is always available and gives two sample phrasings:

- "update my playbook to prefer X"
- "change my escalation threshold to Y"

The relevant skill then writes the change, so the student does not have to open the file.

**If one part of the profile needs fresh answers, redo that part.** This command re-interviews the student on a single part of the profile:

```
/law-student:cold-start-interview --redo <section>
```

The placeholder after `--redo` stands for the part to revisit. The same command with `--redo` and nothing after it runs a full re-interview.

**If you would rather type the change yourself, edit the file.** The note lists direct editing as an alternative to the partial re-interview. The profile is plain text and is stored here:

```
~/.claude/plugins/config/claude-for-legal/law-student/CLAUDE.md
```